`coverage.lostResearchers` lists the researcher agents in a Claude Security plugin scan that did not return. When `coverage.researchersReturned` is below `coverage.researchersDispatched`, the plugin's report spec requires the report to say how many are missing and to name each entry by its reading, with its recorded reason quoted. With more than 10 entries, they are grouped by reason instead. Wherever the report describes what the research covered, it may credit only the readings in `coverage.returnedReadings`.